**Someone handed me a spreadsheet row that just says "Claude memory tool: eligible." Eligible for what, and attached to which request?**

The status attaches to one kind of call: a request to `/v1/messages` that includes the `memory` tool. That tool lets Claude create, read, update and delete files under `/memories` that persist between conversations, with your application running each operation.

For those requests, there are two separate statuses. HIPAA is eligible. Zero data retention (ZDR) is also eligible, with the condition that restrictions apply to Covered Models. Your spreadsheet row would be more accurate split into two cells, one reading "HIPAA: eligible" and the other "ZDR: eligible, restrictions for Covered Models," both labeled with the endpoint `/v1/messages` plus the `memory` tool.